**Changing settings after a TypeScript Agent SDK query has started**

Switching the model, the permission mode or the flag settings layer mid-session requires streaming input mode; the `Query` object from `query()` does these with `setModel(model?)`, `setPermissionMode(mode)` and `applyFlagSettings(settings)`. To persist one allowlisted key for later sessions, call `updateSettings(source, settings)` with `'localSettings'` or `'userSettings'` (SDK v0.3.257 or later). Thinking is configured with the `thinking` option, which replaces the deprecated `setMaxThinkingTokens(number | null)`.

```typescript
// q: Query, in streaming input mode
await q.setModel("default"); // resets to Claude Code's default model
await q.applyFlagSettings({ effortLevel: "high" });
```